**Q: I already have my online store, accounting and team chat hooked up to Claude. If I add Katana, does it sit on its own, and do I need to kick off every check myself?**

It doesn't have to stand alone, and checks can be scheduled. The Claude marketplace listing for Katana Cloud Inventory, inventory management software for product businesses, has a feature titled "Work across your tools." There it says you can combine Katana with your store, accounting and team chat connectors, meaning the links between Claude and those other services. The same feature says you can run checks and updates on a schedule. Note that the scheduling covers updates as well as checks, according to the listing's wording.